**Evaluating Claude's output before sharing it**

Before a seller forwards or presents anything Claude has built, the result needs to be read and evaluated. Gaps in context become visible when Claude has been asked to list what it assumed, and individual claims can be followed to their origin when it has been asked for citations. A territory review prompt can request both, with a report name in every footer and a closing slide of assumptions. Anthropic's AI Fluency course names this kind of evaluation discernment.